**saas-msa-review on vendor negotiating habits**

The saas-msa-review skill, found in the commercial-legal plugin of Anthropic's claude-for-legal repository, includes a note on what to fight over in a subscription deal. It says that SaaS vendors, especially large ones, "negotiate their paper about as willingly as airlines negotiate ticket terms." From that view it draws an instruction: Claude should pick battles per the team's playbook, meaning the negotiating positions the team has recorded in the plugin's CLAUDE.md file.